Searching for a call that creates "the machine" where a font-conversion assistant will run its scripts, a developer at a type foundry finds nothing and suspects a missing feature.

Nothing is missing. Claude Managed Agents uses two related concepts that differ as template and instance. An Environment is a template defining the configuration for container provisioning, and it is managed at `/v1/environments`. A Container is the isolated compute instance that results from that template: the workspace in which the agent's tools (bash, file operations, code) execute. The Container has no API endpoint.

The foundry's developer therefore works with the Environment. After creating an agent with `POST /v1/agents`, they start a session at `/v1/sessions` that references the agent by ID together with the environment and initial instructions. The agent loop, which runs on Anthropic's orchestration layer, acts on the container through tool calls.